**Q: In the support-desk as-tool run, calling diagnostics as a tool was item 4 on the worklist, so it ran as variant v4, didn't it?**

No, it ran as `v1`. In that example run in `anthropics/single-agent-loop-kit` on 2026-10-09, the person chose item 4, calling the `diagnostics` subagent as a tool, as the session's one change, ahead of items 1 to 3. That was their pick and not the default order. Variant numbers follow the order in which changes are actually made, so it became `v1` and was compared with `baseline`. Items 1 to 3 (merging `orders` with `shipping`, folding `returns`, folding `account`) were not started. The next variant was to be `v2`, compared with `v1`.